**A lapsed attestation that is still listed**

This abridged control from the Claude Compliance API Security posture endpoint is rated as if unattested, yet it carries an attestation:

```json
{
  "id": "oauth_conditional_access",
  "status": "not_attested",
  "rating": "not_attested",
  "attestation": {
    "state": "review_due",
    "attested_at": "2026-11-02T09:30:00.008771Z"
  }
}
```

The attestation's end date has come, so it has no influence on the result. Code that checks only whether the object exists would misread it; a `state` other than `in_force` or `null` marks it as not in effect. Attestation kinds that the response withholds while in effect stay `null` after they lapse.